**Exiting Claude Code's SDK mode after an idle period**

Automated workflows and scripts that run Claude Code in SDK mode can have it exit on its own once it has been idle for a specified duration. The environment variable for this, introduced in version 2.0.35, is `CLAUDE_CODE_EXIT_AFTER_STOP_DELAY`. Deny permissions in the localSettings also took on a new role in that version, becoming the destination for `ignorePatterns`, which were migrated out of project config.